**Can I raise `max_tokens` and turn on fast mode for the retry?**

*The user has already waited through one Claude refusal, so I'd like the fallback credit retry to be streamed, fast and longer.*

Streaming and a higher limit are fine, but adding fast mode is not. In the fallback credit beta, a retry that redeems a refusal's token may change six fields: `model`, `max_tokens`, `stop_sequences`, `stream`, `metadata` and `service_tier`.

`speed: "fast"` moves in one direction only. You can remove it when the refused request had it, and you can't introduce it when the request didn't. Keeping it is allowed only where the fallback model has fast mode.

One field has to go: if the refused request included `fallbacks`, delete it from the retry.